A platform may want customers' Claude usage charged to the customers' own organizations. Adding Sign in with Claude (beta) supplies the app with an app-specific ID and, on request, a name and email address, while the person's Claude billing stays inaccessible. For billing usage to the customer's organization, the platform offers linked billing.